Updating a Claude workspace's overrides happens one rate limit group at a time, and each update takes effect within about an hour. To say which group you mean, find its entry in the organization endpoint's response from the Rate Limits API. Skip the `rlg_` identifier inside the entry's `group` object and use the entry's own top-level `id`. That is the value the Set Workspace Rate Limits endpoint expects as `rate_limit_id`. Claude Platform on AWS doesn't offer this operation.